A veteran programmer watches an AI tool take on more of the coding and asks what an experienced engineer is left to do. At LG CNS, where Claude Code is the standard development approach in the 200-engineer Build Center, the work of senior engineers has shifted toward setting direction. They define the tasks a large-scale project requires, decompose those tasks along the right boundaries, and establish the work sequence and the chaining strategy between them, meaning how one stage's output feeds the next. Hyosup Bae, Director and Head of Build Center at LG CNS, described what follows: "Once the strategy and direction are set correctly, the details are then refined to fit the on-site situation and the nature of each individual task."